Choosing a model for integrating single-cell RNA-seq datasets starts with the cell type labels at hand. With no labels, or for exploratory analysis, the bio-research plugin's `scrna_integration.md` (in its scvi-tools skill) points to scVI, whose "Labels Needed" entry is "No". With partial or full labels and a wish for better preservation of the biology, it points to the extension of scVI that uses those labels. That model is scANVI, and its entry reads "Yes (partial OK)".